# Finding which identity provider connection handled an SSO sign-in

An organization can trace a successful single sign-on (SSO) login back to the identity provider connection it came through by reading the Compliance API activity feed at `GET /v1/compliance/activities`. The activity has the type `sso_login_succeeded`, and the connection is named in `idp_connection_id`.

Code that reads this value has to handle two gaps. Older records, created before the field existed, do not contain it. A sign-in that matched none of the parent organization's identity provider connections shows `null` or leaves the field out. A missing field can therefore have either cause.